Mei has been sending pull requests to the Model Context Protocol (MCP) project for months and would like more responsibility. She has pieced together guesses from chat messages about what it takes to move up, and she also worries about what happens if she goes quiet during a long trip.

The document she needs is the MCP Contributor Ladder, which is the canonical definition of each role in the project. For every role it sets out five things: requirements, responsibilities, privileges, the advancement process and the inactivity policy. The advancement process answers her first question and the inactivity policy answers her second. Beyond Maintainers, Core Maintainers and Lead Maintainers, who form the MCP Steering Group, the Contributor Ladder also defines the Member and Community Moderator roles, which sit outside that group.